Anthropic's suspension policy for Claude content and reporting covers two situations. First, Anthropic reserves the right to suspend users who frequently provide manifestly illegal content. Second, it reserves the right to suspend the processing of notices for users who frequently submit notices that are manifestly unfounded. A notice here means a report about content. In both cases Anthropic provides a warning before the suspension takes place.